An engineering lead liked having her agent consult a stronger model, but wanted firm limits on how often, both within one request and over a whole session.

The experimental advisor tool in Anthropic's computer-use-best-practices quickstart, part of the claude-quickstarts repository, lets the executor model ask an advisor model for guidance. Its config fields include:

- `advisor_model`, the model consulted (Opus by default).
- `advisor_max_uses`, a per-request cap.
- `advisor_max_conversation_uses`, the limit for the conversation.
- `advisor_caching`, for advisor-side prompt caching.
- `advisor_reminder_interval`, the number of turns without an advisor call before a reminder.

Her two limits are `advisor_max_uses` and `advisor_max_conversation_uses`. Once the conversation limit is reached, the loop drops the advisor and also strips its result blocks from the history. The stripping is needed because the API rejects orphaned results.